`logging_middleware` below is a complete synchronous middleware for the Anthropic Python SDK. Middleware is code that runs before a request is sent and after its response is received. This one prints the request's method and URL, forwards the request with `call_next(request)`, prints the response's status code, and returns the response. `APIRequest`, `APIResponse` and `CallNext` come from `anthropic`, and `Any` comes from `typing`.

```python
from typing import Any

from anthropic import APIRequest, APIResponse, CallNext


def logging_middleware(request: APIRequest, call_next: CallNext) -> APIResponse[Any]:
    print(f"-> {request.method} {request.url}")
    response = call_next(request)
    print(f"<- {response.status_code}")
    return response
```